A shipyard's developer stores deployment secrets in separate vaults and assumes no single theft could expose Claude's calls to the dry-dock planning tools. One case breaks that assumption.

For an MCP tunnel in Claude Enterprise, the TLS session from Anthropic to the company's proxy doesn't stop proxy impersonation. An attacker can run a proxy that Anthropic trusts and read requests, OAuth tokens included, with any of three credential sets:

- A connect token plus a setup token, which lets the attacker add their own certificate authority (CA).
- A connect token plus a private key, either the CA's or the server certificate's.
- An Owner's account.

The third needs no vault at all. An Owner or Primary Owner can create both tokens, so that person's claude.ai session is sufficient. Exposure of any set calls for responding to a compromise.